A game studio's story-writing companion runs on Claude Fable 5.2, and the team has a list of changes meant to stop it from rewriting earlier turns. The producer asks which ones could alter the writing and so need quality testing.

These are preserved-thinking fixes: they keep replayed `thinking` blocks matching the conversation that produced them. Most preserve behavior by construction, because they change how the history is carried and leave alone what the model is told. Three kinds do not preserve behavior and need an eval:

- replacing a compaction scheme
- choosing to drop thinking at a boundary
- changing what Claude is told or trusts, such as moving a file out of `system` or sending fewer reminders

If the studio moves its style guide out of `system`, that change goes through its eval, test suite or outcome checks.